**Q: Using the Anthropic Python SDK against Claude Models on Google Cloud (Google managed). Must I hand-build the header for the user profile ID?**

Not if you're on the latest version of the client. Create it with `AnthropicVertex`, pass the ID in its user profile argument, and the client sends the header on your behalf.

The header in question is `anthropic-user-profile-id`, and its value is the ID of the user profile that represents your end customer:

```
anthropic-user-profile-id: uprof_011CZkZCu8hGbp5mYRQgUmz9
```

On Claude Models on Google Cloud (Google managed), the ID belongs in that header and not in the request body. A successful response on this platform doesn't confirm that the ID matches one of your profiles, so send only IDs you created, from projects you linked.